`claude plugin eval init`, run from a plugin's root directory, opens an interactive Claude Code session that writes an eval suite. Claude reads the plugin, asks what a good result looks like, and proposes prompts that should and shouldn't trigger it. It designs graders for each prompt, runs them once as a trial, and writes one case directory per prompt under `evals/`, named after the prompt. Leave with `/exit` or Ctrl+D once the suite is ready. Alternatively, ask Claude to run the command in a session already open at the plugin root.

```bash
claude plugin eval init
```